**Headers and URL for project attachments?**

*Terse ask: exact request, and when do I stop paging?*

For a Claude Enterprise organization, send a GET with a Compliance Access Key that has `read:compliance_user_data`:

```bash
curl --fail-with-body -sS -G \
  "https://api.anthropic.com/v1/compliance/apps/projects/{project_id}/attachments" \
  -H "x-api-key: $ANTHROPIC_COMPLIANCE_ACCESS_KEY" \
  -H "anthropic-version: 2026-10-21"
```

The Compliance API replies with a single page made of `data` (the attachments), `has_more`, and `next_page` (an opaque token). Put that token in the `page` query parameter of the following request, and repeat. Stop only when `has_more` is `false`. A page may be short or even empty while `has_more` is still `true`, so the number of entries is not a stopping signal. An Admin API key gets 403 Forbidden on this endpoint.